A Zoom Meeting SDK signature payload, as described in the Meeting SDK Signature Playbook of the partner-built Zoom plugin for Claude, typically contains fields like these:

- `sdkKey`
- `mn` (meeting number)
- `role`
- `iat`, `exp`, `tokenExp`

The playbook lists them under the heading "Required Payload Fields (Common Pattern)" and introduces them as fields one will typically see.